Six routes, split four and two, are how a sandboxed worker talks to Anthropic in one self-hosted setup for Claude Managed Agents. The group of four applies to the session that the sandbox belongs to, and the pair applies to work items in that sandbox's environment, meaning the work queue that the user's machine polls. These numbers describe `ant beta:worker run` inside an NVIDIA OpenShell sandbox, as configured by the OpenShell quickstart in the anthropics/claude-quickstarts repository.